An overlay is a second element that Claude adds, on request, to an interactive canvas it has already built in a Claude.ai chat. Both the original and the addition stay visible, and dragging shows how differently they respond. On a linear regression scatter, for example, a user can write: "Overlay a robust regression on the same points I made. I want to drag the outlier and watch both lines move."